"Which client do I import, and what do I call the model?" asks a developer at a fitness-coaching company. She has been told to run the app's workout summaries through Claude in Amazon Bedrock, and her prototype still has a model ID with no prefix.

For Claude in Amazon Bedrock, the SDK client is `AnthropicBedrockMantle`, documented per language. Model IDs on this platform are prefixed with `anthropic.`, so she replaces the prototype's ID with the prefixed one listed for Bedrock.

Two checks remain before launch. Feature availability is documented for this platform specifically, so she verifies every feature that the summaries depend on. Regions are documented the same way, so she confirms the one she plans to use. Both, along with the authentication paths, are at `https://platform.claude.com/docs/en/build-with-claude/claude-in-amazon-bedrock.md`.